To pick which on-disk settings a Claude Agent SDK agent reads, or to switch off user, project, and local settings together, use the setting sources option. TypeScript calls it `settingSources`, and Python calls it `setting_sources`. Name the sources you want (`"user"`, `"project"`, `"local"`) in an explicit list, or pass `[]` to load none of the three. Passing `[]` is not a complete shutoff: the SDK continues to read inputs such as `~/.claude.json` and managed policy settings.

```typescript
import { query } from "@anthropic-ai/claude-agent-sdk";

for await (const message of query({
  prompt: "Help me refactor the auth module",
  options: { settingSources: [] }
})) {
  if (message.type === "result" && message.subtype === "success") {
    console.log(message.result);
  }
}
```